**Google Cloud Storage and Amazon S3: the last step compared**

Google Cloud Storage adds a pause to the connection of a customer-held bucket in Enterprise Frontier Safeguards (EFS) on Claude Platform. After the customer confirms the setup, wait 10 minutes for the grants to take effect. Then click **Test setup** in the Claude Console, or activate the bucket with the Admin API as you would your own. Amazon S3 has no such wait in its steps, and you can read the Amazon S3 setup files to review the file first.